**Q: I do trademark and copyright, nothing else. I heard the claude-for-legal IP Counsel Plugin lets me set up both and skip the patent questions. True?**

That's correct. Early in setup, the plugin (`ip-legal`) asks which IP areas you actually work in: trademark, patent, copyright, trade secret, open source, or all of them. It skips the questions for areas you don't practice, so naming only trademark and copyright leaves out the patent ones. You don't have to choose a single area either, because the configuration can hold multiple areas in parallel. Later, when you paste something into a skill and the relevant area isn't obvious from it, the skill asks you which area applies.